**How an outside SSH host list can win on a Claude Desktop device**

A different organization's admin console, or a bootstrap server run by someone outside your organization, can end up deciding which SSH hosts Claude Desktop allows on a device. This is possible while the device's configuration isn't yet governed by a Claude Desktop managed profile, because the choice of configuration then rests with the user. The outside list can override the `sshHostAllowlist` that you placed in Claude Code's managed settings.